**If I choose "Every repository in" our account when granting repos to Claude Tag, that's just a snapshot of today's repos, isn't it?**

It's not a snapshot. Selecting **Every repository in** a GitHub account also covers repositories created in that account later, so a repository your team creates next month is included as well. Claude Tag admin settings ask you to confirm the choice with **Connect all**. This option is always **Read and write** and can't be set to **Read-only**. If Claude should use only certain repositories in a workspace or channel, select each one individually in that place's **Access** column on the GitHub page, then click **Save changes**.